Can you have Anthropic fire a trial notification about a failing encryption key or storage bucket? With Claude Platform organization webhooks (beta), you can't, because neither group of events includes a test event. A genuine refusal by your key management service is the only thing that sets off the customer-managed encryption key events, `external_key.failed` and `external_key.recovered`. Nothing but Anthropic's daily bucket check sets off the customer-owned storage events, `external_storage.failed` and `external_storage.recovered`.